**Q: `seed/` vs `bin/` in Deal Desk?**

In the Deal Desk workshop, Anthropic's sample M&A research app on the Claude Managed Agents API, `seed/` holds shared assets and `bin/` holds scripts. Inside `seed/` are the agent and sub-agent definitions (`seed/agents/*.yaml`), the sandbox config (`seed/environments/research.yaml`), memory entries, CSVs for the fictional target companies, and the outcome rubric. The scripts in `bin/` do the provisioning. They are idempotent, they call the Managed Agents API once, and they write the resulting IDs into `.env`. Both workshop apps, `starter/` and `solution/`, use those same provisioned resources.